**So if attackers move at machine speed, the advice is to take people out of incident response entirely, right?**

No. Anthropic's Zero Trust for AI agents guide says the answer is not to remove humans from the loop but to move them off the bookkeeping and onto the decisions. Four kinds of work should be automated: evidence collection, enrichment, correlation and documentation. Three kinds of call stay with people: containment, disclosure and customer communications. The guide's rule is that human decision speed during an incident should never be rate-limited by gathering evidence or producing write-ups.